**Workflows and Mods Compared**

Among the five subdirectories of `claude-code/` in the GitHub repository anthropics/claude-code-playground (`hooks/`, `claude-md/`, `settings/`, `workflows/` and `mods/`), the last two differ in kind from the first three, and they also differ from each other.

| | `claude-code/workflows/` | `claude-code/mods/` |
| --- | --- | --- |
| What an entry is | An end-to-end personal Claude Code setup | A mod, which is a kind of plugin |
| How the README describes it | "end-to-end personal setups that combine the above" | "plugins that change what Claude Code does or draw their own UI" |
| Relation to the other folders | Combines hooks, `CLAUDE.md` files and `settings.json` settings | Listed after workflows as its own kind of setup |

A workflow entry is a combination. The phrase "the above" points back to the three folders listed before it, so a workflow brings hooks, a `CLAUDE.md` file and settings together into a complete personal setup. A mod is defined by its effect: it is a plugin that either alters Claude Code's behavior or draws its own user interface.

The two folders share the same rules for their contents. According to `claude-code/README.md`, every entry in the Claude Code setups directory follows the repository's template, `_template/README.md`, and its pre-flight checklist. That requirement covers workflows and mods as well as the hook, `CLAUDE.md` and settings examples. The repository is maintained by the Anthropic DevRel team, which provides its entries as-is.